**Tool search gave me back just a tool name in a `tool_reference`. Am I supposed to look up the schema and inject it for Claude?**

No lookup code is needed. In the Claude API, tool search results contain a `tool_references` array of `tool_reference` objects, each pointing to a discovered tool:

```json
{"type": "tool_reference", "tool_name": "get_weather"}
```

The API turns each one into the full tool definition automatically before Claude sees it. You never perform that expansion yourself.

One condition falls on you: all the matching definitions must be in the request's `tools` parameter. For the example above, that means sending the complete `get_weather` definition even though it's marked `defer_loading: true`, the flag that keeps it out of context until discovered.